Amara leads a platform team. Her Claude Code plugin has a hook that should act only in projects where someone has set the plugin up, and in all other projects it should do nothing.

The plugin-settings skill in the plugin-dev toolkit (anthropics/claude-plugins-official) calls the answer the quick-exit pattern. A plugin's per-project settings live in a file under `.claude/`, so a missing file means the plugin is not configured there. The hook tests for the file and leaves:

```bash
if [[ ! -f ".claude/my-plugin.local.md" ]]; then
  exit 0  # Not configured
fi
```

The name `my-plugin` stands for the plugin's own name, so Amara substitutes hers. In the skill's sample hook, this check comes before any parsing of the file, and a second check follows later that exits with 0 when the `enabled` field is not `true`.